**Code review: a fan-out load test for `update_doc`**

The submitted MCP Inspector CLI command measures how `notifications/resources/updated` reaches 50 sessions subscribed to `docs://1`:

```bash
mcp-inspector --cli https://example.com/mcp --method tools/call \
  --tool-name update_doc --tool-arg id=1 --load --load-requests 100 \
  --load-concurrency 10 --load-workers 4 --load-connections 5 \
  --load-subscribe docs://1 --load-subscribers 50
```

**Drop `--load-concurrency 10`.** Pairing a tool with `--load-subscribe` makes this a triggered run, in which every successful call should update the resource once. Concurrency must be `1`, so that each notification can be tied to its call and timed from that call's start.

**Drop `--load-workers 4`.** That flag splits a run over several generator processes for loads at which one Node process makes the Inspector the bottleneck. It can't be combined with `--load-subscribe` or `--load-connections`, nor with stepped load, `--load-interval`, `--load-churn` or `--output`. Its value also can't exceed `--load-concurrency` or `--load-requests`. It needs HTTP or SSE, and mcpdo, which runs load tests inside its daemon, lacks it.

**Drop `--load-connections 5`.** Fan-out rules it out, together with `--load-churn`, stepped load, `--load-warmup` and `--load-open-loop`.

The corrected command:

```bash
mcp-inspector --cli https://example.com/mcp --method tools/call \
  --tool-name update_doc --tool-arg id=1 --load --load-requests 100 \
  --load-subscribe docs://1 --load-subscribers 50
```

More than one subscriber needs an HTTP or SSE server, and the extra sessions rely on stored credentials. Check `failed` for sessions that could not open or subscribe, since the run continues without them. Notifications that have not arrived within `--load-subscribe-wait` seconds (default `2`) after the run count as missed. In the `fanout` block, `updates` is the expected number per subscriber. The block also gives `delivered`, `missed`, `sessionsMissed`, `unexpected`, `deliveryMs` and the setup costs `connectMs` and `subscribeMs`.